# What a Zoom Webhook Subscription Is

A webhook subscription tells Zoom which events to report and where to send the reports. Once one is in place, Zoom delivers real-time notifications to an endpoint that you run. The partner-built Zoom plugin in Anthropic's knowledge-work-plugins GitHub repository covers the topic in the subscriptions reference of its webhooks skill.

That reference names four things subscriptions make possible. The first is real-time meeting tracking, which covers meetings starting, meetings ending and changes among participants. The second is automated pipelines for processing recordings, and the third is user lifecycle management. The fourth is skill chaining, in which REST API calls are combined with event-driven workflows.

## The parts of a subscription

The plugin's reference describes the subscription object with three fields:

```json
{
  "notification_endpoint_url": "string (HTTPS URL)",
  "events": ["array of event type strings"],
  "secret_token": "string (for signature verification)"
}
```

Its settings table marks two settings as required. `notification_endpoint_url` is the address that receives notifications, and it has to be an HTTPS endpoint that is publicly accessible. `events` is the array of event types to subscribe to, with each type written as a string such as `meeting.started`. The remaining schema field, `secret_token`, is a string whose purpose is signature verification.

## Where subscriptions are configured

Two methods are available, according to the plugin's reference. The Zoom Marketplace portal is the one it recommends for setup. The Webhook Subscriptions API is the one it offers for programmatic management, where code creates, reads and updates the subscription.